Plan mode in Claude Code is reached by pressing Shift+Tab until the word "plan" appears. With it active, Claude lays out exactly what it intends to do before it touches a file. The Claude Code communications kit, Anthropic's set of draft rollout messages, tells pilot users to switch it on for their first multi-file change and calls it the fastest way to calibrate how much to trust Claude.